Parentheses turn out to be the sticking point when a climbing-gym chain moves its member-question bot from PHP to Go, with a Java billing helper alongside. The PHP version read the name of each Claude API failure, such as `"rate_limit_error"`, straight off the caught exception as a property. Carrying that habit over unchanged fails in the two new languages, because their SDKs return the API error type string from a method.

| Claude API SDK | How to read the error type string |
|---|---|
| Java | method `.errorType()` |
| Go | method `.Type()` |
| Python, TypeScript, Ruby, PHP | property `.type` |

The Go bot first unwraps the error into an `*anthropic.Error` with `errors.As` and then calls `apierr.Type()`. The Java helper calls `.errorType()` on the exception that it caught. Both get the same names that the PHP code saw.